**Q: If I rewind to an earlier checkpoint, does the agent also forget everything said after that point? I was hoping it worked like going back in time for the whole chat.**

It doesn't work that way. In the Claude Agent SDK, a rewind acts on the disk and nothing else. Calling `rewindFiles()` in TypeScript or `rewind_files()` in Python puts the tracked files back to their state at the checkpoint, which is the UUID of a prompt that started a turn. The conversation isn't rolled back: its history and context are intact after the call. So after a rewind you have earlier file contents alongside the full conversation, including the turns in which those files were changed.